`ZoomVideoSDKLiveTranscriptionOperationType` describes the state of a live transcription message in the Zoom Video SDK for Windows. The guide in the partner-built Zoom plugin, found in the anthropics/knowledge-work-plugins repository, lists three values. `ZoomVideoSDKLiveTranscriptionOperationType_N` marks an interim result that may change. `ZoomVideoSDKLiveTranscriptionOperationType_Complete` marks a final result. `ZoomVideoSDKLiveTranscriptionOperationType_Update` marks an update to a result that was delivered earlier.